Threshold compaction (`compact_20260112`, beta header `compact-2026-01-12`) is the Claude Messages API feature that summarizes older context automatically once input tokens reach a set threshold. It can also support a total token budget. Long tasks with many tool-use iterations can consume a significantly growing number of tokens, so a developer sets `pause_after_compaction` to `true` and keeps a counter of compactions in client code. The counter gives an estimate of cumulative usage, and the application concludes the task gracefully when that estimate reaches the budget.